The working directory of a self-hosted Claude Managed Agents worker (beta), such as `/workspace`, must exist before the worker starts. On a new host, create it and give the user that runs the worker write access. In the Python SDK, the path is passed to `EnvironmentWorker` as `workdir`:

```python
worker = EnvironmentWorker(
    client,
    environment_id=environment_id,
    environment_key=environment_key,
    workdir="/workspace",
)
```